# Worked example: an agent on the SDK message thread helper reaches its compaction threshold

A Python agent on the Claude API runs `claude-opus-5-5` through the SDK helper for message threads, a beta feature that holds the conversation on the server so later turns send only new messages. It uses compaction at a token threshold (the `compact_20260112` edit), in which the API writes a summary in a `compaction` block. Threads accept one form of this edit on the Claude API, Claude Platform on AWS and Claude in Microsoft Foundry.

**The compaction turn.** A response arrives with `stop_reason: "compaction"`.

**If the agent just sends its next message.** The helper's request gets a 404 error. Next, it either replays the entire conversation, block included, in a new create request, or it stops using `thread`. That replay has messages ahead of the block, so the API might not store it.

**If the replay isn't stored.** The outcome depends on `unsupported_request_behavior`, set when the helper is created. With `continue_unthreaded`, a second `thread_not_found` on the first continue request after the replay makes the helper stop using `thread`. Without it, the helper replays on every turn. The same setting lets the helper carry on unthreaded after `thread_unsupported_request`, an error that otherwise reaches your code, as `thread_fingerprint_mismatch` does.

**Sending only the summary.** To avoid resending everything, the agent handles the compaction response itself:

1. It verifies that the block's `content` is not `null`.
2. It reads `thread.params`, which holds the fields and conversation for starting a new thread.
3. It sets `messages` to one `assistant` message whose only content is the block, and starts the new thread.

Had `stop_reason` been `"refusal"`, the helper would have taken back that call's messages, and the agent would need to include them in its next request.